**What Claude on Amazon Bedrock is given about a PDF**

Sending a PDF to Claude on Amazon Bedrock means stating the file type, labeling the file and handing over its raw bytes. Requesting citations, so that the answer is traced back to the file, adds one more piece. In Python these become `"format": "pdf"`, a `"name"` value, `"source": {"bytes": file_bytes}` and `"citations": {"enabled": True}`, where `file_bytes` comes from reading the PDF in binary mode. All four entries sit together under a single key named `document`.

```python
"document": {
    "format": "pdf",
    "name": "earth",
    "source": {"bytes": file_bytes},
    "citations": {"enabled": True}
}
```